**`videoOption` and `audioOption` in `ZoomVideoSDKSessionContext`**

`videoOption` and `audioOption` are nested structs inside `ZoomVideoSDKSessionContext`, the join parameters of the Zoom Video SDK for Linux. `videoOption` has the type `ZoomVideoSDKVideoOption`, and its bool `localVideoOn` starts the user with video on. `audioOption` has the type `ZoomVideoSDKAudioOption` and holds two bools: `connect`, which connects to audio, and `mute`, which starts the user muted.

```cpp
struct ZoomVideoSDKVideoOption {
    bool localVideoOn;                   // Start with video on
};

struct ZoomVideoSDKAudioOption {
    bool connect;                        // Connect to audio
    bool mute;                           // Start muted
};
```